One Claude Managed Agents session stream, opened through the `beta()` namespace of the Anthropic Java SDK, mixes several kinds of event, so a handler first identifies each one and then unwraps it. Agent text is recognized by `isAgentMessage()` and unwrapped by `asAgentMessage()`. Tool calls pair `isAgentToolUse()` with `asAgentToolUse()`, and MCP tool calls pair `isAgentMcpToolUse()` with `asAgentMcpToolUse()`. An idle status uses `isSessionStatusIdle()` and `asSessionStatusIdle()`. Errors and termination are detected with `isSessionError()` and `isSessionStatusTerminated()`.

```java
if (event.isAgentMcpToolUse()) {
    var call = event.asAgentMcpToolUse();
} else if (event.isSessionStatusTerminated()) {
    break;
}
```